The region of a CMEK key (your customer-managed encryption key, which wraps Anthropic's data keys) does not have to be in the United States. On Claude Platform and Claude Enterprise, though, Anthropic processes every encryption operation in US regions, so a key located elsewhere carries some latency cost. Anthropic's setup page for each key management service (KMS) names the regions with the lowest latency.